**Designing a queue consumer for Managed Agents webhook events. What should the worker do, step by step, per message?**

Start by reading the event's `type` and `id`, since a Claude Managed Agents webhook (beta) delivers those in place of the full object. Next, make a `GET` call for the object that the `id` points to and act on what comes back. The platform works this way so that each delivery stays small and a retried delivery never hands you stale data.

Add one branch before the fetch. Deletion events, such as `session.deleted`, `agent.deleted` and `deployment.deleted`, refer to something that no longer exists, so a `GET` has nothing to return. For those, skip the call and treat the event as the final word on that resource.